**My handler just overwrites a status column with whichever Claude Managed Agents webhook came in last. A reviewer flagged it. What's wrong with last-write-wins?**

The event that arrives last is not necessarily the one that happened last, because Managed Agents webhooks carry no ordering guarantee. A resource's `.deleted` event can reach you before its `.archived` event, which would leave your column saying "archived" for something that no longer exists. Likewise `session.status_idled` may land ahead of `session.outcome_evaluation_ended`, the event sent when the outcome grader finishes an iteration.

Set the column from the resource you fetch, not from arrival order. For a session event in Python, with `data = event.data`, call `client.beta.sessions.retrieve(data.session_id)` and store what comes back. A `.deleted` event leaves no object to fetch, so treat it as final.